**Why Claude acts before you type in a new project**

Activity right after creating your first Claude Code project, with no message from you, is expected, and it draws on your plan. Sending a message first prevents this turn. During it, Claude might launch a single thread (a worker session) to explore a repository it can read and suggest next steps. It might also list suggested repositories and scheduled tasks under **Setup recommendations**. All of them start switched on, so disable the unwanted ones before clicking **Update setup**. Skipping the list and describing your own work is also fine. Projects are in public beta.